**Q: My importer crashes on older `social_login_succeeded` records because `auth_method` isn't there. Is the Compliance API returning broken data?**

The data is fine, and your importer needs to treat that field as optional. In the Claude Compliance API feed (`GET /v1/compliance/activities`), `social_login_succeeded` marks a successful sign-in with Google, Apple, or Microsoft. Its `auth_method` field gives the method the user authenticated with, and it may be absent on activities recorded before the field was introduced. When present, it is `"social"`, `"unspecified"` or null.

Handle `mfa_method` the same way. It is also optional, and its possible values are `"not_used"`, `"unspecified"` or null. In Python, reading both fields from a parsed activity with `.get()` avoids the crash:

```python
auth_method = activity.get("auth_method")
mfa_method = activity.get("mfa_method")
```